A cap of `50000` on a fetch tool entry bounds the text that a Claude Managed Agents agent takes into context through `web_fetch`. The value must be a positive integer, chosen to suit how much page text the agent should receive. An agent that mostly fetches PDFs is not held to this bound for those files, since binary content falls outside the cap. The field that carries the number is `max_content_tokens`.

```json
{
  "type": "agent_toolset_20260401",
  "configs": [
    { "type": "web_fetch", "name": "web_fetch", "enabled": true, "max_content_tokens": 50000 }
  ]
}
```